**Q: I build iPhone apps. I assumed Claude Code in the desktop app can only write the code and that I have to run it myself to see whether it works. Is that still the case?**

That assumption is out of date. Claude Desktop v1.24012.0 (2026-07-21) added iOS Simulator support to Code sessions. With it, Claude Code can build your iOS app, launch the simulator, and verify the result without leaving the session.

The same release added an iOS Simulator button to the session titlebar. That button appears when the agent launches an app in the simulator, and it reopens the simulator pane in one click.